An operations manager at a logistics firm hears that the rules for tool schemas have changed. She asks whether she must budget engineering time for the shipment-lookup server, which has always returned one object per request to an aging internal app.

She does not need to. The migration path in Model Context Protocol (MCP) proposal SEP-2106 (Final, created 2026-01-06), which opens tool schemas to JSON Schema 2020-12, says that existing servers require no migration to keep working as before. Old clients, such as her internal app, continue to work against object-only servers, meaning those whose `structuredContent` (the machine-readable tool result) is always a JSON object.

Work arises only if the team adopts the new options. A server that starts returning an array or primitive in `structuredContent` MUST also emit a `TextContent` block with the serialized JSON, and old clients may reject the non-object value.